Priors alone are not an acceptable basis for a cost projection in an eval-driven search over Claude model tiers and effort levels. Early projections in one measured program ran about 2× optimistic. Optimism leads to under-pruning: cells appear cheaper than the incumbent, the passing cell whose cost they must beat, and so they stay in the search. Projections should instead multiply the tier's token prices by a measured token profile matched to the candidate's effort.